A head of technology at an asset manager is about to connect Claude to the firm's internal systems, and a colleague asks whether a junior analyst could then see files through Claude that she cannot open herself. Anthropic's guide "The AI investment firm" answers with the principle that access follows existing permissions. Connectors are the links between Claude and a firm's systems. The connectors that each person signs in to use that person's existing permissions, so Claude reaches only what that person can. For the analyst, anything closed to her own login stays closed when she works through such a connector. Agents, meaning Claude set up to carry out a task, are scoped separately: the guide says each agent gets only the access its task needs, set by team and business unit.